**"Hold back" and "ask now" in one conversation**

A team tells its executor model, in the system prompt, to "reserve the advisor for genuine uncertainty". Later a teammate proposes a reminder message urging that executor to consult the advisor. With Claude's beta advisor tool, where the executor does the work and a higher-intelligence advisor model supplies guidance, that combination gives the executor contradictory directions. The proposed reminder is the mid-conversation nudge, and the phrase in the system prompt is restraint language. Whenever restraint language is present, the nudge is skipped entirely.